**Q: Claude Sheets does everything Excel does, correct?**

It did not at launch. On November 10, 2026, when Claude Sheets entered beta, Anthropic said that sheets had simple spreadsheet functionality for now and that it was working on adding more. If you need the full functionality of Excel, Anthropic gives two routes: export your file to .xlsx or CSV, or use Claude for Excel. A spreadsheet started in Claude Sheets can also move to partner tools, where you continue the work. Those partners include Airtable, Asana, monday.com, and Smartsheet.